Whenever an overnight research task comes back unfinished, a film-location scouting tool throws it away and asks Claude again from the beginning. The unfinished items all carry `stop_reason: "pause_turn"`.

In the Message Batches API, that stop reason marks a turn that did not complete, and the turn can be continued. The tool submits the paused assistant content in a follow-up request, exactly as the `pause_turn` continuation pattern prescribes. The follow-up can be another batch request or a synchronous Messages API request. A scout who needs one location this morning can be served synchronously, while the rest go into tonight's batch.

The steps differ if the original request enabled Resumable Messages, which are in beta. In that case the turn is continued in a later batch, with its resumption token sent along with the paused content. The token can expire soon after the batch ends, so resume promptly.